Ravi gave his MCP server a descriptive internal name and built his tool list from it. His Python agent, written with the Claude Agent SDK, now fails with an error of the form "Error: Tool 'mcp__X__Y' not found".

The message means that the model is trying to call a tool that wasn't registered, usually because the name in `allowed_tools` doesn't match the MCP server key. The SDK names MCP tools by this pattern:

```
mcp__{server_key}__{tool_name}
```

Here `server_key` is the dict key used in `mcp_servers={...}`. It is not the server's internal name, which is where Ravi went wrong. If his server is registered under the dict key `"research"`, as in the guided demo of Anthropic's Agent SDK workshop, his entries in `allowed_tools` must begin with `mcp__research__`, whatever the server calls itself internally.